Tying telemetry from Claude for Excel, PowerPoint, Word, or Outlook back to a person is possible when an administrator-managed settings document delivers the OpenTelemetry collector, because Claude for M365 labels each turn's spans and log records with the signed-in member. Model calls that Claude makes in the course of running a tool are left unlabeled and show just the model and token counts. The member attributes are `user.email` and `user.account_uuid`, and a Claude for Government sign-in adds the organization under `organization.id`.